# Three arcs for one perfume promo, compared

The narrative-arc reference in the QuickDesign skill, part of the anthropics/claude-plugins-community repository, holds that editorial commercials work because their beats are planned as a progression. Each of three segments has a job.

- **Open (segment 1):** the subject does something specific that catches attention, and the posture, gaze or action establishes the world.
- **Reveal (segment 2):** this is the punchline. A movement, a turn, a prop shift or something new in frame changes the visual meaningfully, and the segment must earn its place with that change.
- **Close (segment 3):** the payoff brings the open back, lands the call to action and leaves the viewer with the brand mark.

An example editorial perfume promo shows three ways to fill those slots.

| Arc | Open | Reveal | Close |
|---|---|---|---|
| Gaze | Looks off-camera | Slowly turns to lock eyes with the lens | Holds the gaze, slight smile |
| Prop interaction | Crystal between teeth, stillness | Bites down, crystal cracks, chews fragments | Mouth empty, slow swallow, faint smile |
| Product | No bottle, neutral pose | Bottle enters from below, near lips | Bottle held at chest, label readable |

The rows are alternatives. The skill says to pick a single arc before writing prompts and to make every action line advance it. Its reason concerns the video model, Seedance (the QuickDesign CLI lists Seedance 2.0): three independent micro-actions give it no through-line and yield random gestures.

In a voiceover commercial, where the person on screen is not speaking, the arc lives in gaze, posture and props rather than in mouth movement.